A product manager asks an incident agent for a write-up to share and expects the whole text to scroll past in the conversation window. In Anthropic's "Ship Your First Managed Agent" workshop sample, the instructions call for a much shorter reply. The `postmortem-report` skill, which tells the agent how to produce the postmortem as a PDF, ends with this direction: "When it is built, tell the user the file name in one or two sentences. Do not paste the report into the chat."

The summary, table of pages, chart, timelines and action items all belong in the file, which the skill has the agent save as `/mnt/session/outputs/postmortem.pdf`. The product manager should expect a brief message naming that file, and should open the PDF to read the report.